**Worked example: planning a win-back sequence with the email-sequence skill**

Suppose a marketer uses the `email-sequence` skill from the Marketing plugin in Anthropic's knowledge-work-plugins repository and writes only, "Draft a win-back sequence."

**Filling the gaps.** Win-back is one of the skill's eight sequence types, alongside onboarding, lead nurture, re-engagement, product launch, event follow-up, upgrade/upsell and educational drip. The request gives a type but no goal or audience, and the skill tells Claude to ask for missing inputs before proceeding. The marketer replies that the goal is to bring customers back and that the audience is customers who have churned. Segmentation details such as role, industry, behavior triggers or lifecycle stage belong in this answer too.

**Strategy before copy.** No email is drafted until four things are defined. The narrative arc is the story told from first email to last. Journey mapping assigns each email a stage: awareness, consideration, decision, activation or expansion. Escalation logic describes how intensity, urgency or value builds on the previous email. The success definition names the action showing that the recipient should exit; in this example, it is reactivating an account.

**Scheduling.** Each email's timing is written as days after the trigger event or after the previous email, with a note on whether engagement changes it, for example "send sooner if they opened but did not click". Segment/condition notes say who receives the email and who skips it.

**Leaving and returning.** The exit condition removes anyone who converts, so the plan defines conversion as reactivation. A re-entry rule states whether and when someone can come back, and the skill's own example fits here: "if a user churns again 90 days later, re-enter the win-back sequence".